The only record of what Terraform has built for a bike-share support bot sits in a shared drive folder that the whole company can open. Last week someone overwrote it with an older copy.

That record is Terraform state. For Claude Platform resources managed with the Anthropic Terraform provider (`anthropics/anthropic`), it belongs in a remote backend that is encrypted, versioned, access-logged and access-controlled, and that supports locking. Only the pipeline that applies the configuration should be able to read it.

Setups that fit include:

- S3 with a KMS key and least-privilege IAM
- GCS with a customer-managed key
- HCP Terraform

The bike-share team runs on Google Cloud, so it picks GCS with a customer-managed key and grants read access to its apply pipeline alone. It also keeps `.tfstate` files out of version control.